**Excluded users** is the list of GitHub usernames whose pull requests Claude's PR Steward skips. It sits under the **Steward** switch on the **Claude Ship** page, as does **Runs for**, which sets whose pull requests PR Steward works on. When a person on either list changes their GitHub username, add the new username to the same list. Until you do, PR Steward can start on an excluded person's pull requests, and it doesn't start on the pull requests of a person listed under **Runs for**.